# Decision guide: how developers authenticate to an LLM gateway in Claude Code

Each developer machine that runs Claude Code through an LLM gateway needs two things, the gateway address and a credential. You can push both through managed settings or let developers set them, and the variables are identical either way. For most rollouts the address is `ANTHROPIC_BASE_URL`, which sends model requests to the gateway. It is omitted only when a provider-specific base URL such as `ANTHROPIC_BEDROCK_BASE_URL` is used.

**Should developers sign in with company accounts?** The `inferenceIdpOidc` setting enables this when all of the following hold: Claude Code is v2.1.347 or later, you distribute configuration through managed settings, and the gateway accepts tokens from your identity provider. You then issue just one gateway key, for testing.

**Otherwise, create one key per developer** so that usage can be attributed and each person offboarded separately, and pick one delivery method:

| Option | How it works |
| :- | :- |
| `apiKeyHelper` | Runs a command that fetches the key |
| `ANTHROPIC_AUTH_TOKEN` | Static key, sent as `Authorization: Bearer` |
| `ANTHROPIC_API_KEY` | Static key, sent as `x-api-key` |

**Does your organization use fast mode?** The credential choice affects it. Fast mode's availability check calls `api.anthropic.com` directly and does not follow `ANTHROPIC_BASE_URL`. Include `CLAUDE_CODE_SKIP_FAST_MODE_NETWORK_ERRORS` or `CLAUDE_CODE_SKIP_FAST_MODE_ORG_CHECK` if developers authenticate with `ANTHROPIC_AUTH_TOKEN` alone, or with a gateway-issued key in `ANTHROPIC_API_KEY` or from an `apiKeyHelper`. The same applies if your network blocks or intercepts direct requests to `api.anthropic.com`. These variables restore fast mode when the check fails, is intercepted, or is skipped because no Anthropic credential is present.